Amir rebased his documentation-site branch onto main and pushed. He expected fresh comments from Claude, but the check on his pull request now reads **Code review skipped — no new changes**, and he suspects the review failed.

It didn't fail. That title belongs to the **Claude Code Review** check run posted by Code Review, the managed service in which Claude reviews GitHub pull requests. After a push, it means Code Review kept the result of an earlier review instead of starting a new one. It also tells Amir that no Important finding from that earlier review is still open. Important is the 🔴 severity, used for bugs that should be fixed before merging. With none of those outstanding, he doesn't need a new review.